# Exercise: route each project attachment to its content endpoint

**Problem.** A Claude Enterprise organization wants to export the attachments of a claude.ai project through the Compliance API. Write Python that lists every attachment and names the endpoint that serves its content. The Compliance Access Key has the `read:compliance_user_data` scope.

**What to know first.** List project attachments returns one page per request, and each entry has a `type`:

- `project_file` is an uploaded file such as a PDF, image or spreadsheet. Its ID starts with `claude_file_`, or with `claude_proj_file_` in the new projects experience, where Claude runs a project's work in remote sessions.
- `project_doc` is a plain-text document, always `text/plain`, with an ID starting `claude_proj_doc_`.

**Solution.**

```python
import os
import requests

ENDPOINT_FOR = {
    "project_file": "Download file content",
    "project_doc": "Get project document content",
}

def plan_export(project_id):
    url = f"https://api.anthropic.com/v1/compliance/apps/projects/{project_id}/attachments"
    headers = {
        "x-api-key": os.environ["ANTHROPIC_COMPLIANCE_ACCESS_KEY"],
        "anthropic-version": "2026-10-21",
    }
    params = {}
    while True:
        resp = requests.get(url, headers=headers, params=params)
        resp.raise_for_status()
        body = resp.json()
        for item in body["data"]:
            yield item["id"], item["filename"], ENDPOINT_FOR[item["type"]]
        if not body["has_more"]:
            break
        params = {"page": body["next_page"]}
```

**Discussion.** The loop sends `next_page` back as the `page` parameter and stops only when `has_more` is `false`. A final page looks like `"has_more": false` with `"next_page": null`. Stopping on a short or empty page would be a mistake, because such pages can arrive while `has_more` is still `true`.

Routing depends on `type` and ignores the filename. A Word file looks like an upload, but when claude.ai converts it to text as it is added to the project, it is listed as a `project_doc`. Likewise, a document named `requirements.md` reports the `mime_type` `text/plain`.